**How do I test OAuth sign-in for an MCP server behind a Claude Enterprise MCP tunnel?**

*Our Owner just added the connector for an internal MCP server. What's the quickest way to test the OAuth sign-in?*

Go through it the way any member would. In claude.ai, open your own connector settings and connect the connector, which is the entry that points Claude at the MCP server's tunnel hostname plus its path. Sign in at your OAuth authorization server (your identity provider) and approve access. Use a device that can reach the authorization endpoint, which is the sign-in URL that the browser loads. This test works whichever way Claude finds the OAuth endpoints: through the **Tunnel OAuth configuration** connector setting or through edited (split) metadata documents.